An API key kept in a secret manager can reach the Claude Platform CLI without ever becoming an environment variable. The secret manager's read command writes the key to its output, and a pipe passes it to `ant`:

```sh
op read op://vault/anthropic/api-key | ant --api-key-stdin models list
```

What makes `ant` look for the key on standard input is the flag `--api-key-stdin`, placed here ahead of the `models list` subcommand.